A long-running PHP help desk tool still calls a Claude model from before the 4.6 generation. Its maintainer wants that model to reason through tricky refund calculations before replying, and the examples he has found for current models use a different style of setting.

Older Claude models use extended thinking with a fixed budget, a token count that the developer sets for thinking. In the Anthropic PHP SDK the form is `thinking: ['type' => 'enabled', 'budgetTokens' => N]`. Two limits apply: the budget must be at least 1024, and it must be less than `maxTokens`.

```php
$message = $client->messages->create(
    model: $olderModelId,
    maxTokens: 16000,
    thinking: ['type' => 'enabled', 'budgetTokens' => 4000],
    messages: [['role' => 'user', 'content' => $ticket]],
);
```

Here 4000 clears the minimum and stays under 16000. For Claude 4.6 and later models, adaptive thinking is the recommended mode instead.